Getting a freshly rewritten module to green tests involves two scopes of test run in the code-modernization plugin. The narrow scope, used during iteration, covers just the transformed module. The wide scope is the entire suite, executed a single time before moving to Step 4. Each run starts from `modernized/$system/$module` (where `$system` names the legacy system and `$module` the module), uses the target stack's own test command and has its output displayed, with fixes and reruns continuing until everything passes. These instructions to Claude belong to Step 3, "Prove it, and prove the proof can fail", of the `modernize-transform` command.